**Reference card: where a `permission_policy` goes**

In Claude Managed Agents (beta), a permission policy controls when an enabled tool runs. The `auto` policy, written `{"type": "auto"}`, has the server evaluate each call and fits in three places:

| Location | Reach |
| --- | --- |
| `default_config` of the agent toolset or an MCP toolset | Every tool in that toolset |
| An entry in a toolset's `configs` array | The single tool given by `name`, overriding the default |
| A custom tool's definition | That custom tool |

You have to opt in: `auto` is not the API default for any toolset. On Amazon Bedrock, an agent or MCP toolset sent with no policy receives `auto`, or `always_ask` where `auto` isn't available.

The first two rows combine in this Python SDK call, where both toolsets use `auto` and `bash` alone waits for approval:

```python
agent = client.beta.agents.create(
    name="Ops Agent",
    model="claude-opus-5-6",
    mcp_servers=[
        {"type": "url", "name": "github", "url": "https://mcp.example.com/github"},
    ],
    tools=[
        {
            "type": "agent_toolset_20260401",
            "default_config": {"permission_policy": {"type": "auto"}},
            "configs": [{"name": "bash", "permission_policy": {"type": "always_ask"}}],
        },
        {
            "type": "mcp_toolset",
            "mcp_server_name": "github",
            "default_config": {"permission_policy": {"type": "auto"}},
        },
    ],
)
```

To single out one GitHub tool, add a `configs` array to the `mcp_toolset` entry. Each item pairs a `permission_policy` with a `name`, and that `name` is the tool name as the MCP server reports it.

One rule helps choose the overrides when your application passes along untrusted end-user input. Such input, sent in `user.message` events, is counted as your own intent and can lead the server to allow a call under `auto`. List the tools that this end user should never run without review, and give each one an `always_ask` entry.